A freelance translator is scripting a two-column glossary in Word format and has set the column sizes once on the table. She asks whether that single setting is enough.

The docx skill tutorial `docx-js.md`, in the resume-generator demo of the anthropics/claude-agent-sdk-demos repository, says to use both of two settings in the `docx` JavaScript library. The first is a `columnWidths: [width1, width2, ...]` array on the `Table`, which it marks as critical. The second is `width: { size: X, type: WidthType.DXA }` on each `TableCell`. Values are in DXA, twentieths of a point.

```javascript
new Table({
  columnWidths: [4680, 4680],
  rows: [
    new TableRow({
      children: [
        new TableCell({
          width: { size: 4680, type: WidthType.DXA },
          children: [new Paragraph({ children: [new TextRun("Term")] })]
        }),
        new TableCell({
          width: { size: 4680, type: WidthType.DXA },
          children: [new Paragraph({ children: [new TextRun("Translation")] })]
        })
      ]
    })
  ]
})
```

In this glossary each cell repeats the 4680 given for its column.